Before a startup's founder connects the company's financial account to Claude, his co-founder asks a plain question: is the company holding the money actually a bank, and who stands behind the banking?

The Mercury plugin listing in the Claude marketplace answers this in a footnote. According to that listing, "Mercury is a fintech company, not an FDIC-insured bank." The same note says that banking services are provided through two other institutions, Choice Financial Group and Column N.A., which it identifies as Members FDIC.

The founder can therefore report a distinction between two roles. Mercury, whose plugin connects an account to Claude, describes itself as a financial technology company. The FDIC membership named in the listing belongs to Choice Financial Group and Column N.A., the providers of the banking services.